The RFC 7523 `jwt-bearer` grant is what the Anthropic SDK uses to swap credentials in Workload Identity Federation for the Claude API. The SDK posts the JWT from your identity provider to `POST /v1/oauth/token`. Anthropic checks it against the issuer's JWKS, the public keys that verify JWT signatures, and against the match conditions of the federation rule, the resource that binds an issuer to a service account. The response carries a short-lived access token of the form `sk-ant-oat01-...`, which acts on behalf of the service account that the rule targets.